An in-house attorney at a fintech startup sees a regulator's early notice on open banking. The topic is central to his watchlist, so he expects it in the most urgent part of his digest, yet it appears one tier lower.

That placement follows the reg-feed-watcher skill in the regulatory-legal plugin of Anthropic's claude-for-legal repository. The skill tells Claude never to classify an ANPR (Advance Notice of Proposed Rulemaking) or an RFI (Request for Information) as "always material", because the compliance impact is zero until a rule issues. Claude instead checks the issue areas in the notice. If any of them touches the watchlist's always-material categories, the item is classified as review-worthy. An ANPR on open banking in a fintech watchlist is the skill's own example of this case.